# Worked example: adding `pricing-promotions` to a scaffolded merchant agent

A developer has a merchant agent built with `/scaffold-commerce-agent` from the commerce-builder Claude Code plugin (repository anthropics/commerce-agents). None of its flows stages a change yet. The developer types:

```
/add-commerce-flow pricing-promotions
```

The command sends Claude to the project's `CLAUDE.md`, to the section headed `## Commerce agent decision record`. That record states the agent's role, renderer modes, stubbed backend methods and v1 index, and, because this is a merchant agent, its approval surface and `require_host_approval` value. Claude is told to confirm only the entries that the pricing flow changes. Since `stage_*` tools are about to be wired, the developer is also asked to restate the approval entries first.

Suppose the skill is parked at `skills/_staged/pricing-promotions/`, where scaffolded projects keep unindexed flows. The loader ignores that location and reads `skills/<flow>/SKILL.md`, so the directory moves up one level, and the existing copy is compared with the reference. With no copy present, `merchant-agent/skills/pricing-promotions/` would be copied over unchanged. Indexing the flow alters the static prompt.

The tools to wire are `get_pricing_context`, `stage_price_update` and `stage_promotion`, with `present_change_preview` and `present_metrics` for presentation. The agent already has the merchant base tools: `load_skill`, `apply_change`, `discard_change`, `save_memory`, `recall_memories` and `present_suggestions`. As the first flow with a staging tool, this one also needs the backend's `apply_change` and `discard_change`, the guardrails and the recorded approval surface.

The same requirement would have fallen on `catalog-listings` (`search_listings`, `get_listing`, `stage_listing_update`, shown with `present_change_preview`) or `marketing-campaigns` (`get_campaign_performance`, `get_listing`, `stage_campaign`, shown with `present_metrics` and `present_change_preview`) had either come first.